**Does thinking eat into the room for my JSON?**

*My invoices come out to roughly 800 tokens of JSON, so I set the cap at 1,000. I never enabled thinking. Claude's structured output still ends mid-object sometimes, and I can't see why.*

That cap is too tight, and thinking may be running anyway, since it's on by default for many Claude models. Thinking tokens count toward `max_tokens`, and output that the response doesn't return can count toward it too. The JSON that you see is therefore not the whole amount measured against the limit.

Retry with a higher `max_tokens` to get the complete structured output. To size it, estimate the output that you expect with thinking included, and leave room for about twice that.